Limiting Claude to `GET` requests against Datadog, or allowing a route that the connector's initial path prefixes leave out, is done by editing the saved credential in Claude Tag. The connector starts out covering Datadog's read and query routes. To change that, open the Datadog connector from the Claude's connectors tab under Organization settings > Claude Tag, find the credential's row in the Access from table, open its menu, and choose Edit.